**Which exporter writes Claude call spans to the terminal? (TypeScript, OpenTelemetry)**

*Before wiring up anything bigger, I'd like to see in my terminal what spans `@anthropic-ai/sdk` emits. What classes do I need, and which package has them?*

Three classes from `@opentelemetry/sdk-trace` cover it. `ConsoleSpanExporter` prints each span to the console, `SimpleSpanProcessor` takes that exporter in its `exporter` option, and `TracerProvider` takes the processor in its `spanProcessors` array. Then make the provider global with `trace.setGlobalTracerProvider`, which comes from `@opentelemetry/api`:

```typescript
import { trace } from "@opentelemetry/api";
import {
  ConsoleSpanExporter,
  SimpleSpanProcessor,
  TracerProvider,
} from "@opentelemetry/sdk-trace";

const provider = new TracerProvider({
  spanProcessors: [new SimpleSpanProcessor({ exporter: new ConsoleSpanExporter() })],
});
trace.setGlobalTracerProvider(provider);
```

Run this ahead of the first Anthropic TypeScript SDK call that should be traced.